# Troubleshooting: a vault credential is missing from the List Credentials results

**Symptom.** A call to the Claude API's beta List Credentials endpoint, `GET /v1/vaults/{vault_id}/credentials`, succeeds, but an expected credential is absent from the `data` array.

**Check the vault.** One request covers one vault, the one whose identifier fills the `vault_id` path parameter. A credential kept in a different vault is outside the request. In Anthropic's example response the credential carries both its own `id` (`vcrd_011CZkZEMt8gZan2iYPQfSkw`) and a `vault_id` (`vlt_011CZkZDLs7fYzm1hXNPeRjv`). The second kind of value belongs in the path.

**Check for archiving.** Archived credentials stay out of the results unless they are asked for. The optional boolean query parameter `include_archived` is `false` by default, so set it to `true`:

```
GET /v1/vaults/{vault_id}/credentials?include_archived=true
```

The example credential has an `archived_at` field, null in that case, alongside `created_at` and `updated_at`. Its other fields are `type` (`"vault_credential"`), `display_name`, `auth` and `metadata` (`{"environment": "production"}`).

**Check the page size.** When a response holds exactly 20 credentials, the default page size may have cut the list short. A request with no `limit` query parameter returns 20 credentials per page at most. The parameter can be raised as far as 100 and no further:

```
GET /v1/vaults/{vault_id}/credentials?include_archived=true&limit=100
```

A vault with more than 100 matching credentials therefore never fits in one response. A non-null `next_page` token in the response shows that more results are waiting.